**The 95% coverage target for the Browser Use Demo**

More than 95% code coverage is the level to maintain when adding a feature to, or refactoring, Anthropic's Playwright browser automation example for Claude. Alongside that figure come four other expectations: new functionality gets matching tests, all edge cases are covered, the full suite runs before a commit, and any change in test structure is recorded in the README. These guidelines appear in the test README of the Browser Use Demo in the claude-quickstarts repository.